Lucía, a bootcamp student, wrote instructions for her first agent and remembers saving them somewhere, but the Claude Agent SDK does not pick them up. Before changing any code she can confirm that the files sit where Agent Skills belong. Each skill is a `SKILL.md` file inside its own directory. Project skills live in `.claude/skills/` and are available only in the current project, while personal skills live in `~/.claude/skills/` and are available across all her projects. One listing command covers each level:

```bash
# Check project skills
ls .claude/skills/*/SKILL.md

# Check personal skills
ls ~/.claude/skills/*/SKILL.md
```

If her skill appears and the SDK still misses it, two other checks remain: that any explicit `settingSources` (`setting_sources` in Python) includes `user` and `project`, and that `cwd` points at or below the directory containing `.claude/skills/`, within the same repository.